A workload that is about to grow may need more capacity than its current limits on Claude Models on Google Cloud (Anthropic managed) allow, and customers can ask for higher ones. Google Cloud bills for this offering, yet Google Cloud Support covers the account, access, and billing, while questions about limits are treated as questions about Claude. For that reason, the team responsible for rate limits here is Anthropic Support, reachable through https://support.claude.com/en/articles/9015913-how-to-get-support.